Every time one of Claude's shell commands failed to save a file, Marcus added the path to a note on his desk. The note already had `.vscode` and `.mcp.json` on it, and he was building the rest by trial and error while maintaining his team's internal tooling with Claude Code.

His session can show him such paths directly. With Bash sandboxing, the operating system limits where the shell commands Claude runs can write, and writes to some configuration files can fail even inside the working directories. To see more of these paths for the current session, Marcus runs `/sandbox` in Claude Code, opens the **Config** tab, and checks the **Writes denied** row. When he needs to change one of those configuration files, he edits it himself, outside Claude Code.